**I assumed anything in the `env` key of my settings file always applies. Yet `API_TIMEOUT_MS` and `ANTHROPIC_BASE_URL` change nothing in my Claude Desktop local sessions. Is that a bug?**

No, it's expected. Claude Desktop sets a number of environment variables on its own, and `API_TIMEOUT_MS` and `ANTHROPIC_BASE_URL` are two of them, which is why your values made no difference in Code tab local sessions. On top of that, in a local session Claude Code ignores a value for either variable that comes from a settings file.

Each has a different route. A timeout longer than Desktop's 15 minutes means using the Claude Code CLI in your terminal with the variable set in your shell. Using a gateway means setting up Desktop's third-party inference configuration.